# Defining a Code Review Agent in Claude Managed Agents

In Claude Managed Agents (beta header `managed-agents-2026-04-01`), an agent is a stored configuration that sessions refer to by ID. It is created with `POST https://api.anthropic.com/v1/agents`, and its instructions belong in `system`, a top-level string that sits beside `name`, `model` and `tools`. This cURL request defines a reviewer:

```bash
curl -X POST https://api.anthropic.com/v1/agents \
  -H "Content-Type: application/json" \
  -H "x-api-key: $ANTHROPIC_API_KEY" \
  -H "anthropic-version: 2026-10-21" \
  -H "anthropic-beta: managed-agents-2026-04-01" \
  -d '{
    "name": "Code Reviewer",
    "model": "claude-opus-5-6",
    "system": "You are a senior code reviewer. Be thorough and constructive.",
    "tools": [
      {
        "type": "agent_toolset_20260401",
        "default_config": { "permission_policy": { "type": "auto" } },
        "configs": [
          { "name": "web_fetch", "enabled": false },
          { "name": "web_search", "enabled": false }
        ]
      },
      {
        "type": "custom",
        "name": "run_linter",
        "description": "Run the project linter on a file",
        "input_schema": {
          "type": "object",
          "properties": {
            "file_path": { "type": "string", "description": "Path to lint" }
          },
          "required": ["file_path"]
        },
        "permission_policy": { "type": "auto" }
      }
    ]
  }'
```

Two kinds of entry share the `tools` array. The first is the built-in toolset, `agent_toolset_20260401`. Its permission policy is nested inside `default_config`, and its `configs` list switches individual tools on or off by name. Here both web tools are disabled.

The second entry is a custom tool, meaning one that your application runs when the agent calls it and the call is allowed. It is marked `"type": "custom"` and described by a `name`, a `description` and an `input_schema` written in JSON Schema. The schema for `run_linter` declares one string property, `file_path`, and lists it as required.

The permission policy sits at a different depth in each entry. A custom tool has `permission_policy` directly on its definition, next to `name` and `input_schema`, whereas the toolset holds it at `default_config.permission_policy`. Both use `auto` in this request, a policy under which a call can pause for your approval.